**The Skills condition for Claude Tag Bundle plugins**

The Skills condition is one of the checks that the Claude Tag API applies to each plugin added to a Bundle. It requires that your organization hasn't turned skills off in claude.ai. If skills are off, the request returns `400` with `plugin_not_available`. Plugins that Anthropic publishes for Claude Tag are exempt from this condition. The API is in beta, and only Claude Enterprise organizations have access.